# Side by side: two ways to end up holding an `*http.Response` in Go

Code written with the Anthropic Go SDK can obtain an `*http.Response` from a typed method or from a generic HTTP verb method. The snippets look alike, yet they serve different needs.

**From a typed method.** The endpoint is part of the documented Claude API, and you want response headers, the status code or other details in addition to the parsed result. The request option `option.WithResponseInto()` stores the raw response. Here `params` is an `anthropic.MessageNewParams` value:

```go
var response *http.Response
message, err := client.Messages.New(ctx, params, option.WithResponseInto(&response))
```

After checking `err`, you can read `message.Content`, `response.StatusCode` and `response.Header`.

**From a verb method.** The endpoint is undocumented, so no typed method exists. Methods such as `client.Get` and `client.Post` take the path directly, and the response variable is an ordinary argument:

```go
var (
	params map[string]any
	result *http.Response
)
err := client.Post(context.Background(), "/unspecified", params, &result)
```

**How they differ.** In the first snippet the raw response is an extra, and `message` holds the typed result. In the second, `result` is the destination that you pick, and `*http.Response` is one of four possibilities. The others are a `[]byte`, an object that `encoding/json` can deserialize, and a model defined in the library. The input has four forms as well: an `io.Reader`, a `[]byte`, an object that `encoding/json` can serialize, or one of the library's "...Params" structs.

**What they share.** Both go through the same client. The `RequestOptions` configured on it, such as retries, are respected on verb-method requests too. The library's types cover the documented API, and it remains usable for undocumented endpoints, parameters and response properties.